Changing many records at once in Kit, the email marketing service for creators, can be done from Claude with bulk tools. For tags there are `bulk_create_tags`, `bulk_delete_tags`, `bulk_tag_subscribers` and `bulk_remove_tags_from_subscribers`. Custom fields have `bulk_create_custom_fields` and `bulk_update_subscriber_custom_field_values`, while `bulk_create_subscribers` and `bulk_add_subscribers_to_forms` create subscribers and add them to forms. These eight tools are provided by the Kit MCP in the Claude marketplace.